HIPAA readiness on Claude Platform on AWS is an organization-wide configuration: it covers the whole organization once it is on. It doesn't carry over from any other Anthropic organization the customer may have. The setting is also permanent, and an administrator can't disable it after enabling it. Before turning it on, review the feature eligibility table and what HIPAA readiness does not cover.